**Finding a page that a Claude Code session published**

Suppose a Claude Code session published an interactive web page to a private claude.ai URL and you want to find it again. Look in the gallery that holds what you created in claude.ai conversations, because one gallery serves both origins. The page is an artifact, and artifacts from Claude Code show up there next to those from conversations.